"This API key is not scoped to a workspace" opens the error message that the Claude API returns when a key scoped to the organization is used without the `anthropic-workspace-id` header. The status is 400 and the type is `invalid_request_error`. Either add the header with the ID of the workspace to use, or switch to a key scoped to a workspace.

```json
{
  "type": "error",
  "error": {
    "type": "invalid_request_error",
    "message": "This API key is not scoped to a workspace, so this request must include the anthropic-workspace-id header with the ID of the workspace to use. Add the header, or use an API key that is scoped to a workspace."
  },
  "request_id": "req_011CSHoEeqs5C35K2UUqR7Fy"
}
```